Checking whether a Claude model takes web search or code execution is possible through the Models API, though the same check says nothing about web fetch or other server tools. A `true` in `server_tools.web_search.supported` or `server_tools.code_execution.supported` means that some version of the tool works with the model, so a particular version might still not be accepted. If either tool is accepted, the overall flag `server_tools.supported` reads `true`. All three flags belong to the `server_tools` capability.